**The unchanged-history check on Claude Fable 5.1**

The prefix check on Claude Fable 5.1, described on September 1, 2026, confirms that nothing ahead of a replayed thinking block has changed. Three things count: `system`, `tools`, and earlier messages. If one of them was edited, replaying the block returns a 400 error for accounts that are new on or after August 31, 2026. On Amazon Bedrock and Claude Models on Google Cloud (Google managed), whether an account is new is decided by its first use of any Claude model on that platform.